**Changing the relaunch grace period**

*24 hours is too short for some rollouts and too long for urgent fixes. Is that deadline for relaunching Claude Desktop hard-coded?*

It's adjustable. Open the **Telemetry & updates** page in the Enterprise Admin Console, where your Claude Desktop 3P configuration is managed, and set **Configuration relaunch window**. This value controls how long users have to relaunch after a configuration change that needs one, and it accepts anything from 0 to 336 hours in place of the usual 24.

Setting it to 0 removes the grace period: the app requires the restart the moment it sees the change. At the other end, 336 gives users the longest window available.